**If `customTitle` has a value, that proves a person named the session, right?**

Not necessarily. The `customTitle` field of `SDKSessionInfo`, the session metadata type in the TypeScript Agent SDK, holds the session's custom title when one has been set. That can happen in several ways, for example with `--name`, with `/rename`, through a hook's `sessionTitle` output, or by calling `renameSession()`.

When no custom title exists, the field falls back to the AI-generated session title, provided the session has one. A populated `customTitle` can therefore be text that nobody typed. The field's type is `string | undefined`, which covers sessions that have neither kind of title, so check for `undefined` before showing it.